**curl command for rotating a tunnel's connector token**

*No SDK here, only a shell. How do I rotate a Claude API tunnel token with curl?*

Set `TUNNEL_ID` to the tunnel's ID (`tnl_...`) and `ANTHROPIC_API_KEY` to your key, then run:

```bash
curl https://api.anthropic.com/v1/tunnels/$TUNNEL_ID/rotate_token \
    -H 'Content-Type: application/json' \
    -H 'anthropic-version: 2026-10-21' \
    -H 'anthropic-beta: mcp-tunnels-2026-06-22' \
    -H "Authorization: Bearer $ANTHROPIC_API_KEY" \
    -d '{}'
```

This is a POST to the Rotate Tunnel Token endpoint with an empty JSON body, and the response carries the fresh connector token in `tunnel_token`. The `anthropic-beta` header is required because the Tunnels API is in research preview, which also means it may change without a deprecation period. Once the call succeeds, the old token is invalid for new connections, established connections stay up, and a restarted connector must use the new value.